**My local MCP servers showed up after importing to the new machine, but their env vars are blank. Bug?**

That's expected. A Claude Desktop on third-party (3P) export moves the local MCP (Model Context Protocol) servers that you added, if your organization allows them, but it leaves the values of their environment variables empty. You enter the values again on the new device. Until you do, a server might not work, or might run without a limit that you set in a variable. Quit Claude Desktop, edit the config file in a text editor, save it, and reopen the app. The values are in the same file on the old device.